**Common format and transcripts for launch demos**

A shared format and, where sharing is possible, a link to a transcript are what a reader can expect from each model-launch demo that the Anthropic DevRel team publishes. The transcript comes with a condition, since an entry links to one only when it can be shared. The format applies to every entry: in the `launch-demos/` directory of the GitHub repository anthropics/claude-code-playground, each demo is written to the template file `_template/README.md`.